**What does a sensible network allowlist look like for a Claude Managed Agents cloud environment? My agent calls one API, uses MCP servers and installs packages.**

Use `limited` networking and name the hosts explicitly in `allowed_hosts`. Here is a Python SDK example for the Managed Agents beta:

```python
environment = client.beta.environments.create(
    name="api-access",
    config={
        "type": "cloud",
        "networking": {
            "type": "limited",
            "allowed_hosts": ["api.example.com"],
            "allow_mcp_servers": True,
            "allow_package_managers": True,
        },
    },
)
```

The sandbox can then reach `api.example.com`, the MCP server endpoints configured on the agent, and the package registries and code hosts. The recommended approach is least privilege: give the agent only the smallest amount of network access it needs, and audit the allowed hosts on a regular basis.